**I've just taken over as admin for our Claude Enterprise organization and inherited custom roles I didn't set up. If I switch on Claude Code cloud sessions, will I get any warning about who ends up with access?**

You will. On Claude Enterprise, turning on either Claude Code cloud sessions or Remote Control in admin settings asks for confirmation first. That confirmation lists the custom roles that have the permission you're enabling, so you can see who gets access before it happens. If an inherited role on that list shouldn't have the feature yet, the permission itself is changed by editing that custom role in admin settings.